**Claude artifact apps with CMEK, ZDR, HIPAA-ready, hybrid or K-12 setups**

*Which kinds of organizations don't get the normal defaults for installing artifacts as apps? And does zero data retention extend to those apps?*

Three settings control this beta on Claude Team and Enterprise plans: Install as app, App permissions, and Full access to the computer. All three start off for organizations with customer-managed encryption keys (CMEK) or organization-wide zero data retention (ZDR), and for some K-12 organizations.

Organizations with HIPAA-ready configurations or a hybrid deployment face a harder limit, since they can't turn the settings on at all. K-12 organizations can't enable Full access to the computer.

As for ZDR, it doesn't cover installed artifact apps. That holds whether your zero data retention is organization-wide or for Claude Code.